**Q: Our hosts get shut down at a known time, and we're using `--retire-at` on our Claude Code self-hosted runners. Can I hard-code one timestamp about 80 seconds before the host stops?**

That margin is too small, and a hard-coded value is the wrong approach. The gap between the retire time and the moment the host stops must cover three things added together: time for typical turns to finish, the wait for background tasks, and the shutdown time the runner logs at startup. The 80 seconds logged at default settings (`This runner needs up to 80s`) is only the third part.

Compute the retire time at each launch, for example as the output of `date +%s` plus the runner's intended lifetime. Self-hosted environments are in public beta on Team and Enterprise plans.